**Keeping an unsent draft across a background session restart in Claude Code**

A half-written prompt can outlast the process of a Claude Code background session, provided you stashed it while attached. After the process has been stopped or restarted, opening the session again lets you restore the text. Anything you pasted into that draft is lost across the restart, so it has to be pasted again. The key for both steps, stashing the prompt and restoring it, is `Ctrl+S`.